Sarah Kummerfeld, Chief Scientific Officer of the Garvan Institute of Medical Research, told Anthropic in a customer Q&A that with Claude even the institute's PhD students were "essentially becoming managers." A PhD student typically does all the work and writes every line of code, she explained, and that takes a long time. With Claude the students manage a team of AI agents instead. She said this lets them be a lot more productive, think at a high level, get into the science and come up with hypotheses in a way that wasn't possible before.